**A new user turn continues a cut-off response**

A new user turn is the way to continue truncated output on current Claude models, namely Claude Opus 5.5, Claude Sonnet 5.5, Claude Fable 5.1 and Claude Haiku 5.5. The turn asks the model to resume, for example:

```python
{"role": "user", "content": "Continue exactly where you left off."}
```

It replaces assistant prefill, the technique of ending a Claude API request with the partial text as an assistant message. Prefill is accepted only on legacy Claude Haiku 4.5, and the current models answer it with a 400.